**Q: We run Claude Sonnet 4.6 and Claude Opus 4.7 through Microsoft Foundry and want to flip both over to Azure hosting. Where's the setting?**

Neither model has an Azure-hosted version. On Microsoft Foundry, these Claude models run only hosted on Anthropic, meaning on Anthropic's infrastructure:

- Opus 4.7 (`claude-opus-4-7`), Opus 4.6 (`claude-opus-4-6`), and the deprecated Opus 4.5 (`claude-opus-4-5`)
- Sonnet 4.6 (`claude-sonnet-4-6`)
- Fable 5.2, 5.1, and 5 (`claude-fable-5-2`, `claude-fable-5-1`, `claude-fable-5`)

Claude Opus 5.6 and the Claude Mythos 5.2, 5.1, and 5 models are also Anthropic-hosted only. Getting Azure hosting means changing models, for example to Claude Sonnet 5 (`claude-sonnet-5`) or Claude Opus 4.8 (`claude-opus-4-8`). Create a new deployment, then pass its name in `model`.